`Paginate` is the auto-pagination method of the Anthropic C# SDK. Called on a page of results from a Claude API list method, it returns an `IAsyncEnumerable` that yields all results across all pages, item by item. More pages are fetched automatically as needed. In this example, `parameters` holds the list request's parameters:

```csharp
using System;

var page = await client.Messages.Batches.List(parameters);
await foreach (var item in page.Paginate())
{
    Console.WriteLine(item);
}
```